# How to Turn On Prompt Caching for Tools and System Prompts in Python

These steps add prompt caching to a Python function that builds a `params` dictionary for a Claude request on Google Cloud's Vertex AI. Content is marked for caching with a `cache_control` field whose value is `{"type": "ephemeral"}`.

**Step 1: Mark the tool schemas.** The field goes on the final tool in the list. Copy the list and that tool before adding it:

```python
if tools:
    tools_clone = tools.copy()
    last_tool = tools_clone[-1].copy()
    last_tool["cache_control"] = {"type": "ephemeral"}
    tools_clone[-1] = last_tool
    params["tools"] = tools_clone
```

Both copies matter. They leave your original tool definitions untouched, and changing the originals could cause issues if you reorder the tools later.

**Step 2: Mark the system prompt.** For caching, the `system` parameter has to be a list that holds a text block, and the cache field lives in that block:

```python
if system:
    params["system"] = [
        {
            "type": "text",
            "text": system,
            "cache_control": {"type": "ephemeral"}
        }
    ]
```

**Step 3: Confirm the result.** Send a request and look at the usage field of the response. The first request with cacheable content shows `cache_creation_input_tokens`, the number of tokens Claude wrote to the cache. Send the identical tools and system prompt again, and usage shows `cache_read_input_tokens` in its place, which means the stored work was reused. If nothing is written on the first request, the content up to the breakpoint may be shorter than the minimum length that caching requires.